**Q: If my prompt is about embedding a meeting but also mentions the REST API, the Zoom plugin's example router will send me to the REST skill, won't it?**

It won't. In the example `zoom-general` router of the Zoom plugin in Anthropic's knowledge-work-plugins repository, `pickPrimarySkill` tests SDK intents first as a hard guardrail, so SDK embed and custom-video requests do not fall back to REST. Here `s` holds the boolean keyword signals detected in the query:

```ts
if (s.meetingCustomUi) return 'zoom-meeting-sdk-web-component-view';
if (s.meetingEmbed && !s.customVideo) return 'zoom-meeting-sdk-web';
if (s.meetingEmbed) return 'zoom-meeting-sdk';
if (s.customVideo && !s.meetingEmbed) return 'zoom-video-sdk-web';
```

Custom meeting UI wins outright and goes to `zoom-meeting-sdk-web-component-view`. Otherwise, meeting embed without custom video goes to `zoom-meeting-sdk-web`, meeting embed with custom video goes to `zoom-meeting-sdk`, and custom video without meeting embed goes to `zoom-video-sdk-web`.